Two identifiers belong in any question to Anthropic about a refused Claude Platform request attributed to an end customer: the ID of the request and the `uprof_` ID of the user profile it carried. The profile itself may not explain the refusal, since the cause can be something absent from its enforcement fields, `enforcement_status` and `enforcement_actions`. Refusals are possible even when `enforcement_status` reads `unrestricted`.